**Q: How can I tell which kinds of events each of our Anthropic webhook endpoints receives, and which endpoint is which, from Terraform?**

Read two attributes from the `anthropic_beta_organization_webhooks` data source in the Anthropic Terraform provider (`anthropics/anthropic`, in public beta). The data source returns webhook endpoints in a list called `items`, and each entry carries both values.

`enabled_events` lists the event types delivered to the endpoint. Its type is Set of String. `id` is a String holding the ID of the webhook endpoint, which lets you match a set of event types to a specific endpoint. Both attributes are read-only, so this data source reports an endpoint's event types without offering a way to set them.